An investing club's chat bot should open a workspace for a Costco analysis whenever a member asks for one. Its Python developer assumed that one call would set up the agent, its surroundings and the run together.

In Claude Managed Agents (beta), the run is a session, and the session-create call refers to an agent and an environment that already exist. Both are created separately, beforehand. In this Python SDK example, `client` is an `Anthropic()` instance, and `agent` and `environment` are those existing resources:

```python
session = client.beta.sessions.create(
    agent=agent.id,
    environment_id=environment.id,
    title="Financial analysis on Costco",
)
```

The two parameters are named differently: `agent` and `environment_id`. With the session in hand, the bot can send a `user.define_outcome` event, which states the goal and the rubric that a grader will score the result against.